**I've been treating few-shot samples in a Claude support prompt as FAQ pairs only. Refusals and tool use need their own mechanism, right?**

That's too narrow. Sample conversations in a Claude customer support prompt can model guardrails and tool calls as well as ordinary answers. Two of the five samples in Anthropic's Python Acme Insurance example do this. The first declines a product the company doesn't sell and redirects the customer:

```text
<example 1>
H: Hi, do you offer commercial insurance for small businesses?

A: Ah! Unfortunately, we don't offer commercial insurance at this time.
However, we do provide a range of personal insurance products including car insurance and electric car insurance.
Would you like to know more about these offerings?
</example 1>
```

The fifth shows the lead-up to a tool call: the assistant asks for vehicle and driver details, then says it will use the quoting tool. You still write the guardrails out as rules and define the tool itself separately; the samples show both in action.